"Why does one of these chats have no title, and why did another one change its title?" a client service associate asks while looking at an advisor's history in CAISey, the assistant of CAIS. The file `ask-caisey.md` in Anthropic's Claude for Financial Advisors plugin describes both cases. According to that file, CAISey names a thread itself from its first question and may rename it when the thread is continued. A thread whose first answer looked nothing up gets no name and shows in the advisor's history as "New Chat", like an empty chat. The file draws two rules from this for questions sent through the `ask_caisey` tool: an opening question always names its subject, and a thread is never found by its name.